In the commercial-legal plugin of anthropics/claude-for-legal, vendor-agreement-review is a reference skill, meaning another command loads it and users do not invoke it directly. Its frontmatter includes these lines:

```yaml
name: vendor-agreement-review
user-invocable: false
```

The description in the same frontmatter says the skill is loaded by `/commercial-legal:review` when a vendor MSA (master services agreement), services agreement or similar document is detected.